**iOS Simulator pane: state the goal**

The iOS Simulator pane in Claude Code Desktop, in public beta on macOS, opens when Claude runs or checks your app in a simulator. If it stays closed, Claude may not have recognized that you wanted a run or test, so one thing to try is saying so explicitly. A request that names both the simulator and the action looks like this:

```text
run the app in the iOS Simulator and tap through the signup flow
```